How finely can a Claude Platform customer decide where inference runs? Under the legacy global routing opt-out, the only unit was the whole organization, and every request stayed on US-based infrastructure. The current data residency controls offer two smaller units. For a workspace, the Console settings `allowed_inference_geos` and `default_inference_geo` apply one geo policy to all of its keys. For a single API call to a Claude 4.6 or later model, the `inference_geo` parameter selects `"us"` or `"global"`.